A product manager at a travel booking company has to write a migration plan for an assistant made of a router and several specialist agents. She needs to know what order the work should go in.

Anthropic's single agent loop kit lays out three stages:

1. **Measure.** Find the evals (scored test tasks) that already exist, fill the gaps, and score the system as it stands today. If there are none, the kit builds one with the user.
2. **Combine.** Merge the subagents that always run together.
3. **Fold.** Turn each remaining subagent into a skill and tools inside the main agent, one at a time, and compare results. Subagents that earn their own context are kept and called as tools.

Measuring comes first because the kit scores every change on the same eval before and after, so her plan needs today's score as its starting point.